**Carrying a conversation forward in very old code**

Mei is auditing a language-practice chatbot written in January 2024. A comment warns that the chat endpoint is not yet final, and a helper function rebuilds each of Claude's replies by hand before including it in the next request.

Both date from before version 0.16.0 of the Anthropic Python SDK, released on 2024-02-13. In that version the Messages API became generally available. The SDK had first added the messages endpoint in version 0.8.0 (2023-12-19), so the chatbot was written in the gap between the two releases.

Version 0.16.0 also allowed a message response to be passed in request params, the parameters of a request. With the project on at least 0.16.0, Mei can delete the warning comment and review whether the rebuilding helper is still needed.